A display made of the prompt, a single-line summary of tool activity with edit diffstats, and the final response arrived with Claude Code 2.1.97, dated April 8, 2026. It was offered in `NO_FLICKER` mode, where pressing `Ctrl+O` switched it on and off. Claude Code called this display the focus view.